**Decision guide: which output to request when Claude digitizes a recipe**

After you upload a photo of a handwritten recipe to Claude, the same content can come back in several forms. Pick according to how the recipe will be used.

| Your need | What to ask Claude for |
|---|---|
| A legible copy of the text | A clean, typed version |
| A readable recipe that still feels old | A formatted card that preserves the vintage character |
| Something relatives open from a link | An HTML artifact |
| Something to print or download | A PDF |
| Several recipes that look alike | One shared template across all uploads |

**When the HTML artifact fits.** An artifact here is an interactive page that Claude creates. For a recipe it can include a serving size adjuster that recalculates ingredient quantities automatically, a section with cultural context about the dish, and the image of the original handwritten card on display. You share it and send the link to others. Whether you can share an artifact, and how, depends on your Claude plan.

**When the PDF fits.** Request a PDF if the recipe needs to be printed or downloaded. Since Claude can produce the same content in multiple formats, you can ask for both versions of one recipe.

**When you have a batch.** Upload the items together and give an instruction such as "use the same template, typography, and color scheme across all of these." Claude then applies consistent formatting. The technique also works for product sheets, team profiles or any collection where visual consistency matters.